`vault_ids`, an argument of `client.beta.sessions.create`, attaches the vault that contains the GitHub MCP OAuth credential to a Claude Managed Agents session. That credential authenticates MCP tools such as `create_pull_request`. It is distinct from the `authorization_token` on the `github_repository` resource, which is the repository clone token and does not serve as MCP authentication. A Python SDK session that both mounts a repository and calls GitHub MCP tools passes each one:

```python
session = client.beta.sessions.create(
    agent=agent.id,
    environment_id=env_id,
    vault_ids=[vault_id],  # GitHub MCP OAuth credential
    resources=[{
        "type": "github_repository",
        "url": "https://github.com/owner/repo",
        "authorization_token": os.environ["GITHUB_TOKEN"],  # clone token
    }],
)
```